# Where Anthropic SDK tracing with OpenTelemetry is available

The Anthropic SDK can emit OpenTelemetry spans from inside your application, one for each request that it sends. This feature is called SDK tracing. Your application's OpenTelemetry exporter then delivers the spans to your observability platform.

Availability has two dimensions, the model and the platform. The model dimension is simple: SDK tracing works with every Claude model, so picking one model over another never decides whether you get spans.

The platform dimension depends on which API you call:

| Platform | Messages API | Managed Agents |
| --- | --- | --- |
| Claude API | Available | Available |
| Claude Platform on AWS | Available | Available |
| Claude Models on Google Cloud (Anthropic managed) | Available | Available |
| Amazon Bedrock | Available | Not listed |
| Amazon Bedrock (bedrock-runtime) | Available | Not listed |
| Claude Models on Google Cloud (Google managed) | Available | Not listed |
| Microsoft Foundry | Available | Not listed |

Each "Available" cell applies to all models.

Reading down the first column shows that Messages API calls can be traced by the SDK on all seven platforms. The second column is narrower. Three platforms offer SDK tracing for Managed Agents as well as for the Messages API: the Claude API, Claude Platform on AWS, and Claude Models on Google Cloud (Anthropic managed). The remaining four, which are both Amazon Bedrock entries, the Google managed offering, and Microsoft Foundry, have SDK tracing listed for the Messages API alone.